Cloud work from Claude Code or Cowork can be absent from your usage summary for several reasons. A large number of sessions and tasks means only the most recent get read, which can drop older ones. A long session contributes only its beginning and is occasionally omitted altogether. A session that was unreadable at the moment of generation may not show up either. These limits apply to the monthly recap on Claude's Reflect page, available on Free, Pro, Max and Ultra plans when memory is turned on.